**A second job that never got moving**

At a textbook publisher, an agent checks the answer keys of a long math series. The session had already hit its spending cap when the agent kicked off another background job, and that job sat still from the start. The editor wonders whether to launch it again.

No relaunch is needed. In Claude Managed Agents (beta), the job is a workflow run, the execution of a program that the agent writes to run many agents, and the session's budget moves it between running and idle. A run that the agent starts after the budget is reached begins idle. A run that is already running pauses at the budget and sends `workflow_run.status_idle`.

Raising or removing the budget resumes the run, and `workflow_run.status_running` follows. The exception is a run that an interrupt also paused, which a budget change doesn't restart. The budget's amount is in cents, so `"500"` is $5.